The Email field in the Internal help contact section of a Claude Team or Enterprise organization holds the address that members use for questions about access, seats, and managed features. A shared inbox works, such as the address of an IT help desk. The value has to be an email address rather than a link, and accented or non-Latin characters are not allowed in the address.